**Q: Why bother giving Haiku the whole apparatus in math-olympiad? Wouldn't a stripped-down version make more sense for the weakest tier?**

The math-olympiad skill, a Claude Code plugin for competition math in anthropics/claude-plugins-official, takes the opposite view. Its `model_tier_defaults.md` file states the rationale directly: "The skill's value is highest where the base model is weakest. Give Haiku the full harness." The harness is the structure the skill builds around the model. For the Haiku tier, it consists of 12 parallel solvers, 7 verifiers with thresholds of 5 confirms or 3 refutes, a sweep of all 12 verifier patterns, and a presentation pass with 3 drafts.